**English Language Arts in the `k12-lesson-differentiation` skill**

The `k12-lesson-differentiation` skill, published in the anthropics/k12-teacher-skills repository, adapts an existing lesson into below, at and above proficiency-level tiers. Its reference for the Learning Commons Knowledge Graph (KG), a connector that supplies academic standards, sets out what Claude looks up for an English Language Arts (ELA) lesson when the connector is available.

The work begins before any call is made. Common Core State Standards (CCSS) for ELA have distinct strands: Reading Literature (RL), Reading Informational (RI), Writing (W), Speaking and Listening (SL), and Language (L). Claude is told to identify the strand first, since the strand shapes how the differentiation is structured. A below-tier scaffold for a writing standard looks different than one for a reading standard.

The standard is then resolved with `find_standard_statement`, passing `academicSubject="English Language Arts"` and, if the teacher's state is known, `jurisdiction="<state>"`. Three things are kept: the verbatim standard text, its `code`, and its `caseIdentifierUUID`. When the graph answers with a state-specific standard, that standard's code and text are used verbatim.

Sub-skills depend on grade. For K-2 standards only, Claude calls:

```
find_learning_components_from_standard(caseIdentifierUUID)
```

This yields up to 5 sub-skill descriptions. Learning components for grades 3 and up are not yet available in the KG, so the call is skipped there and sub-skills are drafted from the standard statement. The sub-skills serve as a check that all learning components remain in scope across all three tiers.

Progressions come from outside the graph. `find_standards_progression_from_standard` returns no data for ELA, so it is not called. Prerequisite and forward standards are taken from CCSS vertical alignment for the strand, such as the parallel standards of the prior grade and the next grade.